Anthropic's Small Business plugin includes a contract-review skill with a rule about three words in contract headings. If a section heading mentions "Schedule," "Exhibit," or "Appendix," Claude is told to flag it explicitly and to ensure that it was read. The rule appears in the skill's gotchas file, in the Good example for handling large PDFs that might otherwise be truncated partway through the analysis.